# Worked example: turning on SCIM from Okta to Claude

Priya is an Owner on a Claude Enterprise plan and also administers Okta. Her Okta app named "Claude" already has its SAML single sign-on (SSO) settings. She now wants Okta to create people in Claude automatically through SCIM provisioning, which is available on Enterprise plans and eligible Console organizations but not on Team plans.

**Connecting the API.** Priya opens the app's **Provisioning** tab and clicks "Configure API Integration." She checks **Enable API integration**, then copies in the SCIM Base URL and the API Token from the WorkOS setup flow, the SSO setup flow in Claude's Identity and access settings. She clicks "Test API credentials" to verify them and saves.

**Choosing what Okta does.** Under **To App**, she enables three options: **Create Users**, **Update User Attributes**, and **Deactivate Users**.

**Matching the email field.** In **Attribute Mappings → To App**, she finds the email attribute mapped to `user.login`, while her SAML assertion sends `user.email`. SCIM and SAML must rely on the same Okta field for email, and this particular mismatch commonly leaves people unable to log in after provisioning. She changes the mapping to `user.email`.

**Granting access.** On the **Assignments** tab, she assigns the Okta group for her design team. Because SCIM is on, Okta provisions those people automatically. Had she used just-in-time (JIT) provisioning, each designer would have been provisioned at their first SSO login.

**Confirming the result.** Priya reads the provisioning logs to confirm that the designers were created in Claude. She then asks one of them to act as the test user, complete SSO, and confirm that he lands in the organization's workspace.